**There's a Beta badge on my tunnel's page. Does it matter for a CA replacement?**

*I figured the badge was cosmetic and planned to replace the CA on our Claude Enterprise MCP tunnel as usual.*

The badge matters: it marks a research preview tunnel. An existing MCP tunnel in claude.ai is a research preview tunnel if its page shows a **Beta** badge, shows **Beta token**, or has no **Connect tokens** section. Any one of those signs is enough.

For such a tunnel, read the guidance on upgrading from research preview before you start replacing the certificate authority (CA). An Owner or Primary Owner can open the tunnel's page from **Organization settings > Tunnels** to check for these signs.